**I'm new to this and keep finding fragments. Could someone show one complete terminal command for watching a Managed Agents session's events on Amazon Bedrock?**

Here is the whole curl call for the Stream Events endpoint of the Managed Agents beta on Amazon Bedrock:

```bash
curl https://bedrock.$AWS_REGION.amazonaws.com/anthropic/v1/sessions/$SESSION_ID/events/stream \
    -H 'anthropic-version: 2026-10-21' \
    -H 'anthropic-beta: managed-agents-2026-04-01' \
    --aws-sigv4 "aws:amz:$AWS_REGION:bedrock" \
    --user "$AWS_ACCESS_KEY_ID:$AWS_SECRET_ACCESS_KEY" \
    -H "x-amz-security-token: $AWS_SESSION_TOKEN"
```

Set five environment variables first: `AWS_REGION`, `SESSION_ID`, `AWS_ACCESS_KEY_ID`, `AWS_SECRET_ACCESS_KEY` and `AWS_SESSION_TOKEN`. The first line picks the region and the session. The next two lines send the API version and the beta name. The last three handle authentication with AWS Signature Version 4 (SigV4): the signing option, the key pair, and the session token. The request is a GET, and the session's events come back as server-sent events.